A progress display built on incremental tool-input fragments may have nothing to show until the end for certain tools on Claude Opus 5.6 or Claude Sonnet 5.6. This can happen even when the tool has `eager_input_streaming: true`, the Claude API setting that normally streams input as it is generated. On these models, input checking continues for one category of tool, and the whole input can then be delivered at once. The category is tools that also set `strict: true`.